The storage bill of a meal-kit support bot hasn't dropped, even though Anthropic's permissions on the old Amazon S3 bucket were removed last month. The developer expected the bucket to be empty by now.

That bucket served as customer-owned storage for Enterprise Frontier Safeguards (EFS), which is in beta on Claude Platform, and removing Anthropic's access doesn't empty it. The two kinds of content follow different rules:

- **Sealed Safety Data** stays until the developer deletes it.
- **Transcripts and Safety Cases** that were already there stay until the bucket's lifecycle rules expire them.

So clearing the Sealed Safety Data is the bucket owner's own task. The old bucket is meant to be kept until everything in it is past the retention period and it is no longer listed under **Storage destinations** in the Claude Console.